**Q: Which jurisdiction does the ip-legal cease-desist skill draft for, and what if the infringer operates somewhere we haven't registered?**

The cease-desist skill in Anthropic's claude-for-legal IP Counsel plugin assumes the jurisdiction declared in the matter, or the footprint listed under `Registered in:` in your practice profile, the plugin's configuration file. When the infringing conduct, the counterparty or the forum lies outside that assumption, the skill tells Claude to flag the mismatch before drafting the cease-and-desist letter, because the draft may not apply as written. The skill ties this caution to trademark rights being territorial and copyright enforcement being jurisdiction-specific.